An event planner drags files between folders after every conference, renames them one by one, posts a recap on the team site, and updates a venue tracker row by row. She wants Claude Desktop to take over the tidying.

Two write scopes (Microsoft Graph permissions) of the local Microsoft 365 connector cover it. `Files.ReadWrite.All` lets Claude create, update, rename, move, copy, and delete files and folders that the user can edit in OneDrive and SharePoint, and make a sharing link for a file. Combined with `Sites.Read.All`, it also lets Claude publish an HTML page on a SharePoint site and change that page later, which suits the recap.

The tracker is a SharePoint list, so it calls for `Sites.ReadWrite.All`, which enables creating, updating, and deleting list items. Her administrator adds these scopes to the entry's `scope` field and consents them on the app registration.